A zoo's keepers ask Claude about feeding rosters kept in an internal tool. The IT generalist has five sticky notes for tomorrow's certificate change and has lost track of their sequence. He also doubts that the "delete" note is needed.

When setup created the certificate authority (CA) of a Claude Enterprise MCP tunnel (no certificate was supplied), the replacement begins like this:

1. Print the old CA fingerprint and record it.
2. Have an Owner create a setup token for this tunnel under **Setup tokens**.
3. Delete the stored CA.
4. Run setup immediately.
5. Check that the stored CA signed the stored server certificate, then serve the new certificate.

Step 3 is required, because the setup component keeps a stored CA when it runs again. It is also irreversible, so the tunnel must have room under its two-CA limit first.